**We ship Monday. Can the eval wait until after a few prompt tweaks?** Our translation tool runs on Claude and has never had a scoring script.

You can edit prompts, but it won't be hill-climbing, which means iterating against a fixed eval to move its score. With nothing to measure against, you are editing and hoping. The `/claude-api hillclimb` flow stops at its first step when the app has no eval script and routes you to `/claude-api build-eval`. Run that flow first. Return to hill-climbing once it has given you two things: a script you can run and a baseline number. Later changes to the translation tool are compared with that baseline.